`skills/get` is how a host reaches a file newly added to a skill under SEP-2640, the Model Context Protocol (MCP) Skills Extension (Final, created 2026-04-23). The method takes the URI of the skill's `SKILL.md` and returns a fresh entry. Because the entry's `resources` set has now changed, any persisted content-bound approval (approval tied to the skill's content) is revoked and must be obtained again. The new file is readable only under the refreshed entry. Hosts SHOULD present the sequence as a changed skill needing re-approval, not as a read error.